**`ENABLE_PROMPT_CACHING_1H_BEDROCK` in Claude Code**

`ENABLE_PROMPT_CACHING_1H_BEDROCK` is a deprecated Claude Code environment variable. Its replacement is `ENABLE_PROMPT_CACHING_1H`, which, set to `1`, requests a 1-hour prompt cache TTL (time to live) instead of the default 5 minutes; 1-hour cache writes are billed at a higher rate. The deprecated name also has a gap in coverage: it does nothing in Claude apps gateway sessions, including sessions where the gateway routes requests to Amazon Bedrock.

```bash
export ENABLE_PROMPT_CACHING_1H=1
claude
```